**Locating a character you can't see**

A build engineer named Tomás knows that something unprintable is blocking his Claude Code skill, and he has started deleting lines one at a time to find it. The error already points to the spot. The `No shell command in <name> was run` message ends with the refused command and displays every refused character as `�`:

```text
No shell command in /my-skill was run, because the Bash tool does not accept one of them: command contains control characters that would be hidden in the approval dialog. Unprintable characters are shown as � below: remove them from the skill or command file, or from the arguments or options substituted into it.
build.sh --target�dist
```

Here the bad character sits between `--target` and `dist`. Tomás should remove the character that each `�` stands for. It can be in the skill or command file itself, or in the arguments or options substituted into that file, so he checks both places.